Message Batches and token counting differ on one specific 400 error, "The block is bound to a different conversation". The error concerns a thinking block that failed the prefix check, meaning content ahead of it changed after Claude wrote it, or a thinking block between others was moved or left out. A batch item that gives no value for `thinking.block_binding.prefix_mismatch_behavior` never gets this error; the API drops the invalid blocks or, on some models, can let them through. Token counting on the Claude API has no such exemption and can return the error.